**Recognizing a cart_ identifier**

A string such as `cart_01Tu9VwXyZaBcDeFgHiJkLmN` identifies an Artifact in the Claude Compliance API. It appears in the example response of `GET /v1/compliance/apps/code/artifacts`, where the `cart_` prefix sets it apart from the owner's `user_` identifier and from the opaque version identifier `1741803761-9f3a`. Incremental exports that use overlapping time windows dedupe on this value. The tagged ID is found in the `id` field of each Artifact object that List Code Artifacts returns in `data`.